Before an established investment thesis can be revised, Claude needs to know what has changed, so it asks the user to supply the new data point or development. That instruction applies only to updating a thesis that already exists, not to creating one. It appears in Step 1, "Define or Load Thesis", of the thesis-tracker skill that Anthropic publishes in its anthropics/financial-services repository.